Three conditions kept a dedicated verification subagent worthwhile in Anthropic's view as of January 23, 2026: the lead orchestrating model is less capable, the checking needs specialized tools, or the team wants explicit verification checkpoints enforced in its workflow. "Building multi-agent systems: When and how to use them" set these out after noting a trend among stronger models. More capable orchestrators were becoming increasingly able to judge their subagents' output themselves, with no separate checking step, and the model the article named as an example was Claude Opus 4.5.